Owners of a Garmin, COROS, Suunto or Apple Watch can have Claude place structured workouts directly on the device, ready for a one-tap start. The workouts use the wearer's own zones, and they are built when the wearer requests either one session or an entire training plan. That description comes from the Claude marketplace listing of the plugin responsible, athletedata.